# Decision Guide: Opus, Sonnet or Haiku in Claude Code

Matching the model to the job affects both the quality of the result and how long your usage lasts in Claude Code. Opus costs several times more per turn than Sonnet, and Sonnet costs more than Haiku. Spending Opus on routine work is the fastest way to drain a daily limit.

**Is this ordinary coding or a hard problem?** Start with Opus. It is the recommended starting point for most coding, including features, debugging, refactors and architecture calls. Its deeper reasoning helps with large cross-cutting refactors, difficult debugging and architectural decisions. It also uses meaningfully more of your quota, so consider Sonnet once the work becomes routine.

**Is the task light and well scoped?** Choose Sonnet, which is fast, capable and cost-efficient.

**Is the work quick or mechanical?** Choose Haiku, the fastest and cheapest of the three. It suits quick lookups, simple edits and high-volume scripted runs.

| Task | Reasonable model |
| --- | --- |
| Refactor that cuts across much of a codebase | Opus |
| Deciding between two architectures | Opus |
| A small change with clear boundaries | Sonnet |
| Renaming a variable or adding log lines | Haiku |
| Explaining a regex or writing boilerplate | Haiku |

**Acting on the choice.** Run `/model` at any time. It shows which model is in use, lists the models available to your account, and lets you switch between them. This guide uses the names Opus, Sonnet and Haiku without versions because exact model names, versions and availability change over time. For your account, `/model` is always the source of truth.